**`RepResult.perf` and the rest of an adapter's work**

`RepResult.perf` is one of the things a report adapter fills in for the full viewer of the claude-api skill's `/claude-api hillclimb` workflow; it is computed from `usage`. An adapter is needed when an eval run directory has a different shape from the standard one. Besides the perf values, it assembles `Turn[]` from the raw content blocks and declares the metrics. Such an adapter typically runs to a few dozen lines, follows the skill's report schema, and is passed straight to `render()`.